A regional sales analyst named Tom needs a decision report from 20 pages of sales records. His prompt to Claude opens with a request, dumps the records straight underneath, and ends with five numbered steps. Nothing marks where the request stops and the records start, or where the records end and the steps begin.

That missing boundary is the risk. Given a prompt like this, Claude might have trouble telling the instructions apart from the data it is meant to analyze. Tom can draw the line with XML tags, which are named markers in angle brackets that open and close around a block of text:

```
Write a one page decision report on our sales.

<sales_records>
{sales_records}
</sales_records>

Follow these steps:
1. ...
```

The records now have a visible start and end, and everything outside the tags reads as instruction.